Joel maintains a shared HTTP wrapper that sets default headers for his team's Claude API calls. A colleague now needs to read the credentials stored in a Claude Tag Bundle, and Joel wants to know which version and beta values to configure.

List Bundle Credentials, the beta endpoint at `GET /v1/organizations/claude_tag/bundles/{bundle_id}/credentials`, accepts two headers that are both marked optional: `anthropic-version`, a string, and `anthropic-beta`, an array of `AnthropicBeta` values. Anthropic's curl example for the endpoint sends both, with these values:

```
anthropic-version: 2026-10-21
anthropic-beta: experimental-claude-tag-2026-10-21
```

Joel can add those two lines to the wrapper for this call so that it matches the example. The same example authenticates with a third header, `Authorization: Bearer $ANTHROPIC_API_KEY`.